Reviewing bids for an AI project, a procurement officer at a hospital supplier sees "Claude certified" next to several names. She has seen credentials before that only meant someone sat through videos, and she wants to know what this one proves. Anthropic says a certification from the Claude Certification Program represents validated capability rather than course attendance. Every exam is proctored, meaning taken under supervision, and identity-verified. Subject matter experts, including Anthropic's own Applied AI team, designed each exam to reflect real work done in the field. Each credential also maps to a specific role, from everyday practical use to building with the Claude API to architecting large-scale enterprise deployments. Anthropic designed it that way so that a buyer knows what a certified person was tested on.